**Before tools like Solve Intelligence came along, what went into writing a patent application?**

It was manual work from start to finish. As Anthropic's case study on Solve Intelligence describes it, an attorney read the disclosure materials, interviewed the inventors to pin down what made the technology novel, and then scoped the claims so that they captured that novelty. The stakes were high because a patent is only as strong as the document behind it, and a single missed detail could weaken a client's patent. The labor also had a cost in attention, since each hour spent poring over documents was an hour away from the client.